Two steps start a turn of work in a Claude Managed Agents session: sending the user's message and listening for what the agent does. Their order matters. If the message goes out first, the agent may emit events before the listener is connected, and the session's SSE (server-sent events) stream carries nothing that predates its opening. Listening first closes that gap, and the pattern is named stream-first. In Java (beta namespace) it looks like this:

```java
try (var stream = client.beta().sessions().events().streamStreaming(session.id())) {
    client.beta().sessions().events().send(session.id(), EventSendParams.builder()
        .addEvent(BetaManagedAgentsUserMessageEventParams.builder()
            .addTextContent("Summarize the repo README")
            .build())
        .build());
    // read events from the stream here
}
```